Event organizers hand a venue-scouting agent a guest count and a date, and Claude then checks availability, capacity and transit links through one tool after another. The developer hard-coded a label for each tool, such as "Checking capacity", but the labels say nothing about what turned up. The team also prefers not to put Claude's reasoning in front of customers.

Progress updates fit both wishes. They are short notes that Claude writes between tool calls, covering what it found and what comes next. An app can display them as a status line during tool use while the thinking, Claude's working-out before an answer, stays hidden.

For the venue agent, each note replaces the previous one on screen. Organizers read about findings and next steps in place of a fixed label.